`get-started` is one of the two skills in the ORTEX plugin for Claude, the marketplace plugin that supplies ORTEX's stock and financial data. Its job is to introduce the plugin. The skill's description names four occasions for using it: the user has just added ORTEX, asks what ORTEX can do here, asks what data is available, or asks how to start using it.